**Q: I'm new to the Claude API. My tasks are clearly defined, like fixing a ticket or running a narrow internal agent. Is there a recent model meant for that, and what does it cost?**

Claude Sonnet 5.6 is the one to look at. It was built for well-scoped coding, agent, and enterprise workloads, and it launched on December 21, 2026. In requests you identify it by its model ID, `claude-sonnet-5-6`.

The price is $2 USD per MTok of input and $10 USD per MTok of output, where MTok stands for one million tokens. That is half of what Claude Opus 5.6 charges ($4 input, $20 output), a model launched the same day for long-running agentic coding and knowledge work.